**Code-review checklist for an MCP app's payload handling**

MCP apps render interactive widgets in chat from tool results whose size the host limits. A reviewer can check a server against these points from the payload-budgeting reference that ships with the `build-mcp-app` skill in Anthropic's mcp-server-dev plugin.

**Column pruning reads expressions as well as field keys.** When the server shrinks a payload by keeping only the columns that the rendering spec (the widget's drawing instructions) references, it must search for two kinds of reference: `field: "..."` keys, and `datum.X` or `datum['X']` written inside expression strings. The case to watch for is an alias created by a `calculate` transform. The alias is listed under `field:`, but the column it is computed from appears only as `datum.X`. A pruner that reads `field:` keys alone discards that underlying column, and the widget ends up with NaN.

**Truncation is announced.** Removing rows is the final step in reducing a payload. A server that takes it adds `{ truncated: N }` to the payload, giving the widget what it needs to label the data.

**Asset helpers are hidden from Claude.** Blobs that only the widget uses, such as geometry or image bytes, come from a separate tool that the widget calls through `app.callServerTool` after mount. That tool should carry `_meta.ui.visibility: ["app"]`, which prevents it from appearing in Claude's tool list.